To mark where historical columns end and projected columns begin, a model can carry a thin vertical line between the two. Horizontal borders then mark the level of aggregation: single under a subtotal, double under a grand total, and thick after a section total such as Total Assets. This set of border rules is what the 3-statement-model skill calls its Visual Separation Guidelines, written in `references/formatting.md` within Anthropic's GitHub repository anthropics/financial-services.